**Q: Missed appointments are a headache at my barbershop. What can the MakeBox plugin for Claude do about clients who don't turn up?**

Beauty Salon CRM by MakeBox has a component called `salon-no-shows` devoted to this. It does four things: lists the clients who missed a visit, notes who came and who did not, confirms tomorrow's visits, and writes a friendly message with a new time. A shop would call on it by asking who did not show up or who missed a visit. Barber salons are among the businesses the plugin is built for, together with hair, nail and lash salons, and it needs a CRM connected through MakeBox to work.